During the 4 minutes that a slow test run might take, an application using async tools on the Claude Messages API can have no request in flight at all. The previous response has already come back, and the next request isn't sent until the tests are done. What fills the gap is a pending tool call from Claude that the application deliberately leaves without a result until then: the call to `wait`.